**I checked that my eval questions don't contain the answers. Is there anywhere else Claude could be seeing them?**

Several places. Label leakage means the expected answer, or a near-paraphrase of it, appears anywhere the model can see. The question is only one such location. Check all of these:

- the prompt
- few-shot examples
- the system message
- tool descriptions
- files an agent can read

Searching for exact strings is not sufficient, since a near-paraphrase counts as a leak too. Look especially hard at few-shot examples: leakage is common in setups assembled by copy-pasting from the golden set, the collection of cases with their reference answers. An example copied from there can hand the model the answer to a case it is being tested on.